Volunteers at a local history society use a planning bot to organize their archive. One asks it to catalog 300 scanned letters, and the bot mentions a duration far shorter than any volunteer could manage. The developer wonders whether to multiply such numbers by a fixed factor.

The cause lies in how Claude Sonnet 5.6 estimates time. When you give it a task, its time estimates usually assume that the model does the work itself. The better fix is in the prompt: ask for a timeline if you need one, and say who will do the work.

```text
Give a timeline for cataloging these 300 letters.
Two volunteers will do the work by hand, on Saturdays only.
```

Check older prompts for this during migration, because instructions written for another model can work differently on Claude Sonnet 5.6.